**Decision guide: does Snapchat Ads by Markifact cover the job?**

An advertiser who wants to work on Snapchat Ads from within Claude can check a planned task against what Markifact claims for Snapchat Ads by Markifact, a plugin in the Claude marketplace. The listing credits the work to Markifact's Snapchat Ads MCP, and the answers below report Markifact's description of it.

*Is the advertising on Snapchat?* That is the platform this plugin addresses. It is listed as a way to create, manage and report on Snapchat Ads in Claude.

*Does the task call for something new to be built?* Markifact names campaigns and ad squads among the things its MCP builds, together with ads in collection, story, video and image formats. A plan for a campaign with one video ad and one collection ad falls within that list.

*Does it concern budgets, audiences or lead forms?* All three appear in Markifact's listing as things the MCP manages.

*Is a report what is needed?* Pulling reports is also among the capabilities that Markifact states.

*Who has the last word on a change?* The user does. Markifact states that each change waits for the user's approval, so an advertiser should expect to approve the new video ad from the example above, and equally any edit to a budget, an audience or a lead form, before it proceeds.